**Is an MCP elicitation answered or still waiting on Amazon Bedrock?**

Two checks settle the state of an MCP elicitation in a beta Managed Agents session on Amazon Bedrock. First, search the event list of the session itself, since a child thread's list is the wrong place; an event there carrying the matching `mcp_elicitation_id` is the answer that was applied. Second, when no such event exists, read the most recent status event of each thread that is not `terminated`. The elicitation is still pending only when its id appears in that event's `stop_reason.event_ids` field.